**Resumable Messages: platform availability**

Resumable Messages, which lets a Claude response pause and be resumed with a token, is in beta on the Claude API, Amazon Bedrock, Claude Platform on AWS, Microsoft Foundry and Claude Models on Google Cloud, in both the Anthropic managed and the Google managed form. Amazon Bedrock carries limits. The feature is not available in AWS GovCloud, and on Amazon Bedrock (bedrock-runtime) it works only through InvokeModel, not through Converse.